**One mechanism for servers, two for clients**

Obtaining the information required to interact with an authorization server puts a heavier duty on a Model Context Protocol (MCP) client than on the server. In version 2026-07-28 of MCP authorization, the authorization server satisfies its MUST by offering a single discovery mechanism, though it can offer both. The client's MUST covers the pair, so it has to handle RFC 8414 (OAuth 2.0 Authorization Server Metadata) as well as OpenID Connect Discovery 1.0.